Sam writes TypeScript and wants to study working code for both halves of a system in which a server reports upstream happenings and a client reacts to them. He would prefer something built on the official SDK to his own polling loop.

SEP-3415, the Model Context Protocol (MCP) Events extension proposal created 2026-10-05, listed a matching reference implementation: typescript-sdk pull request #3209 (https://github.com/modelcontextprotocol/typescript-sdk/pull/3209). It implements the extension on the official MCP TypeScript SDK for both the server and the client, and it covers all three delivery modes, which are poll, push and webhook.

Two cautions apply. The code sits under experimental `ext/events` subpaths, and the SEP described the pull request as in review. Since the SEP is a historical record of the accepted design, Sam should check the pull request for its present state before depending on it.